**If our outbound network rules are locked down in Claude, Cowork can't touch the internet at all, correct?**

Only partly. On Claude Team and Enterprise plans where Chat and Cowork are separate options, Cowork does respect your organization's current network egress permissions, meaning its outbound network access settings. Review them before enabling Cowork, in **Organization settings > Capabilities** under **Code execution**.

Several features sit outside those permissions: web fetch, web search, artifacts, and MCPs, including Claude in Chrome. Tightening egress leaves these unaffected. Web search can be turned off in **Organization settings > Capabilities**, and Claude in Chrome can be turned off in **Organization settings**.